Reading one matter's files while working on another is forbidden unless `Cross-matter context` is `on`. With matter workspaces enabled, context and overrides come from the active matter's `matter.md`, and outputs go to `~/.claude/plugins/config/claude-for-legal/employment-legal/matters/<matter-slug>/`, the folder for that matter. These are instructions given to Claude by the internal-investigation skill, which is part of the employment-legal plugin in Anthropic's claude-for-legal GitHub repository.